**Side effects of moving model traffic off the direct Claude API**

After an operator points a self-hosted Claude Managed Agents server at a cloud provider or puts a model gateway in the path, images and documents given as a `url` source stop loading, because that source type needs the Claude API with no gateway. Async tools also have to be left out of new sessions if the route is a model gateway or Amazon Bedrock in AWS GovCloud. Both effects trace back to the optional feature called choice of inference provider, which lets the server use the Claude API, a cloud provider or the operator's gateway.